**What the Fysigo plugin covers**

The Fysigo plugin for Claude, an 18+ only plugin for running a Fysigo coaching practice, covers a defined set of areas. According to its marketplace listing, these are training programs, clients and assignments, peptide and supplement logs and schedules entered by members, sleep and recovery, workout logs, recipes and products. Claude reaches them through the Fysigo MCP connector, which connects to app.fysigo.com.